**Windows: a held plugin copy survives a failed Claude Code install**

On Windows, a program can keep hold of a Claude Code plugin's installed copy during an install of that plugin. Claude Code then leaves the existing files in place and drops the freshly downloaded ones, so your previous version remains installed. You can recognize this outcome by its wording: the error says the installed copy `could not be replaced`, along with `It was not replaced and the new copy was discarded`.